**Q: I'm not much of a command-line person. Once the QuickDesign skill is set up in Claude Code, how do I actually use it?**

You ask Claude Code in plain language. With the QuickDesign skill installed, requests such as "generate a UGC ad for this product page" or "analyze Kizik's recent ads" route through the skill, which calls `quickdesign …` commands on your behalf.

The skill is bundled with the `@quickdesign/cli` npm package, the command-line interface for QuickDesign, and `quickdesign init` is the recommended way to install it. Its reference docs cover image, video, Spy Brands (the competitor ad library), Brand DNA and UGC pipelines.